**Can it close a ticket?**

A dispatcher finishes a call with a technician and would like to have Claude mark the job done and send a note to the team. His company keeps its service tickets in Motherboard, a service knowledge platform for field service teams, and he has added the Motherboard connector to Claude.

The connector will not do this. It is strictly read-only: it cannot create, change or delete anything, take actions, or post messages. Updating the ticket and messaging the team both fall outside what it allows, so the dispatcher has to handle them outside the connector. What Claude can do through it is read. The dispatcher can ask it to look up the ticket, search related equipment records, or read the company's SOP (standard operating procedure) for the job, and none of those requests changes anything in Motherboard.